**Two things to reason about separately in a code-running agent**

An agent built on the Claude API that runs code has a cached prompt prefix and also a container with state, and the two are independent. Prompt caching, set up with `cache_control` markers, concerns the tool definitions, system prompt and messages of a request. Container state belongs to the code execution tool. A developer who changes `tool_choice`, for example, invalidates the messages cache, and that is an event in the prompt cache rather than in the container. When planning breakpoints or TTLs, treat code execution's container state as outside that plan.